# Briefing: What the Claude Code GitHub Action Leaves to You

**Subject:** limits on git and repository operations in `anthropics/claude-code-action`, as described in the action's FAQ.

**Git scope.** Within the action, Claude's git work consists of creating commits and pushing them. Merging branches, rebasing, force pushing and other destructive git operations fall outside it. Claude is also configured never to push anywhere except the branch where it was invoked, which is either its own branch or the PR branch.

**Rebasing.** The restriction lives in the system prompt that the action gives Claude. Granting the underlying git tools therefore does not lift it. The FAQ's example is `--allowedTools "Bash(git rebase:*)"`: with that grant in place, it says, Claude will still decline a rebase request and explain the limitation rather than run the command. Anyone who needs a rebase should perform it locally, or with the Claude Code CLI outside the action, and push the result.

**Pull requests.** By default the action does not open them. Claude pushes its commits to a branch and supplies a link to a pre-filled PR submission page. Two reasons are given for this design: the repository's branch protection rules continue to be followed, and the user keeps final control over whether a PR is created.

**Workflow files.** A request to update a workflow file will not be carried out, because the GitHub App for Claude has no workflow write access. The reason is security: withholding that access keeps Claude from modifying CI/CD configurations in ways that could have unintended consequences. The FAQ says of this limit, "This is something we may reconsider in the future."